**Q: What does "mistaking building for validating" mean? I saw it listed as a startup mistake.**

The phrase comes from Anthropic's Founder's Playbook for AI-native startups, where it is one of three challenges of the early Idea stage. It describes a flow in which a founder has an idea, immediately builds a prototype, and treats the prototype's existence as validation, without ever testing whether the hypothesis is true. The guide explains why this happens now: until very recently, even a basic prototype typically took months, along with real dev time and budget. With that hurdle largely gone, AI makes it easy to skip validation. According to the guide, many first-time and even experienced founders make this mistake.